You tried to add a plugin marketplace in a Claude Code session, and the interactive plugin panel opened on its **Discover** tab instead. That is what happens with the spelling `/plugin add <source>`, which leaves out a word. The command that actually adds a marketplace, meaning a catalog of plugins to install from, is `/plugin marketplace add <source>`.